**Twenty-four tools for social media scheduling in Claude**

Twenty-four tools appear on one social media scheduler's page in Claude's marketplace. Five concern drafts, namely `create_draft`, `get_draft`, `list_drafts`, `edit_draft`, and `delete_draft`. The queue is covered by `get_queue` and `get_queue_schedule`, media by `create_media_upload` and `get_media_status`, and tags by `create_tag`. All of these names belong to the tool list of the Typefully integration.